# Review notes: a runbook for leaked MCP tunnel connect tokens on Helm

The draft under review covers replacing a leaked connect token, the credential a cluster uses to connect to a Claude Enterprise MCP tunnel, on Helm installs named `mcp-tunnel`.

**"If the rollout stalls, roll back one revision."** Remove this. When you store the token yourself, a revision that names the old Secret brings back the Secret with the leaked token. Setting `tunnel.connectTokenSecret` to the old name has the same effect and is also ruled out.

**"Create the Secret."** Give the command. It takes the token from a silent prompt through stdin, uses the key `connect-token`, and prints the new name:

```bash
(
  printf 'Connect token: '; read -rs TOKEN; echo
  [ -n "$TOKEN" ] && printf %s "$TOKEN" |
    kubectl -n mcp-tunnel create secret generic "tunnel-connect-$(date +%Y%m%d%H%M)" \
      --from-file=connect-token=/dev/stdin
)
```

**"Delete the Secrets once the change is applied."** This is too early and too broad. Run the check below first:

```bash
kubectl -n mcp-tunnel get pods -l app.kubernetes.io/instance=mcp-tunnel,app.kubernetes.io/component=gateway \
  -o jsonpath='{..env[?(@.name=="TUNNEL_TOKEN")].valueFrom.secretKeyRef.name}'
```

Deletion is allowed when the output contains only the new name. It applies to the old Secret whose name was recorded, and the `mcp-tunnel` Secret stays.

**"Same steps for clusters with a secrets tool."** They differ. Where a secrets tool writes the token, no new Secret is created. The tool writes the new token to the existing Secret, and someone confirms it is there. The pods restart when `tunnel.tokenVersion` is changed to any new value and the change is applied. Add a line saying the leaked token must never be written back.